Paytm Payment Gateway names three audiences in its Claude marketplace listing: merchants, developers and operations teams. The listing says that, once connected, Claude becomes the user's "payments co-pilot" and works directly with the user's Paytm merchant account. Both the list of audiences and the co-pilot description are the listing's own wording about the product.